A graduate student notices that whenever she shows a checker her scratch reasoning along with a proof, the checker agrees with her. She wonders how an automated solver avoids the same trap. The math-olympiad skill, from Anthropic's claude-plugins-official repository, uses what it calls "dual context isolation."

A verifier, the agent that attacks a candidate proof, is kept blind to two things. The first is the solver's thinking trace, which the skill says biases a verifier toward agreement. The second is the verdicts of other verifiers, because social proof also biases. In practice the thinking is stripped before verification, and the verifier gets a fresh context with only the cleaned proof. No earlier verdict is passed along, so each verifier thinks it is the first to look.